**Why a project listing can contain `cowork_remote` or `null` surfaces**

Not every remote session listed for a new-experience project in the Claude Compliance API (Claude Enterprise) has `product_surface` equal to `claude_projects`. Most sessions that moved in from a classic project are included and keep their own value, for instance `cowork_remote`. Scheduled task runs with a separate session can be included when they began on November 24, 2026 or later, and a Claude Code run among them shows `null`. Runs inside the conversation or a thread are covered too. All arrive through the `project_ids[]` filter on `GET /v1/compliance/apps/sessions/remote`.